**Account-based and machine-based plugin delivery**

A member who finds their organization's plugin in claude.ai chat, in Cowork, and in a Claude Code session synced from their claude.ai account is receiving it through the account, which is how a rollout through organization settings on claude.ai works. A plugin that arrives in Claude Code on each machine where the organization's settings have been delivered comes from Claude Code managed settings instead. Team and Enterprise organizations can use either route for a plugin they built.